An `mcp_servers` entry describes one MCP (Model Context Protocol) server for an agent in Claude Managed Agents (beta). The TypeScript example passes it to `client.beta.agents.create` with `type: "url"`, a `name` and a `url`. Authentication stays out of this declaration; the server's credentials belong in a vault, which a session attaches.

```typescript
const agent = await client.beta.agents.create({
  name: "MCP Agent",
  model: "claude-opus-5-6",
  mcp_servers: [
    { type: "url", name: "my-tools", url: "https://my-mcp-server.example.com/sse" },
  ],
  tools: [{ type: "mcp_toolset", mcp_server_name: "my-tools" }],
});
```